The update operation on a Claude Managed Agents (beta) agent follows three basic rules. First, it generates a new version of the agent when the configuration changes. Second, fields left out of the request keep their stored values, so the request needs only the fields being changed. Third, the API rejects it if the agent has been archived. An agent here is the reusable, versioned configuration of model, system prompt, tools, MCP servers and skills that sessions reference by ID.